**First week with Claude Managed Agents. I want the built-in tools for my agent, but it has no reason to browse the web. Is the bundle all-or-nothing in Ruby?**

No, you can switch individual tools. The built-in toolset is one entry in the `tools:` array of `client.beta.agents.create`, with two settings:

```ruby
{
  type: "agent_toolset_20260401",
  default_config: {permission_policy: {type: "auto"}},
  configs: [
    {name: "web_fetch", enabled: false},
    {name: "web_search", enabled: false}
  ]
}
```

`default_config` carries the toolset's default permission policy, set to `auto` in this example. `configs` is a list that turns single tools on or off by `name`, and here it disables both web tools. Set `enabled` to true on `web_fetch` or `web_search` only when the job as described needs the web; a general-purpose or open-ended job keeps them off.